Collecting an agent's finished work from Claude Managed Agents (beta) starts inside the session, where the agent has to save its results under `/mnt/session/outputs/`. Your Python program then asks for the files tied to that session and filters them, because the inputs you mounted are listed next to the outputs. The flag that marks an entry to fetch is `downloadable`, and the listing method is `client.beta.files.list`, called with the session ID as `scope_id` and the beta `managed-agents-2026-04-01`.

```python
listing = client.beta.files.list(
    scope_id=session.id,
    betas=["managed-agents-2026-04-01"],
)
outputs = [f for f in listing.data if f.downloadable]
```